**I saw `WaitTool20261101` in some PHP and C# snippets for Claude async tools. What do I instantiate in Ruby?**

Nothing. With the Ruby SDK you describe the wait tool as an ordinary hash and give the status as an ordinary string. The wait tool is the `tools` entry that async tools on the Messages API require, and the status marks a `tool_result` whose real outcome comes later.

```ruby
client = Anthropic::Client.new(max_retries: 10)

wait_tool = {type: "wait_20261101", name: "wait", max_wait_seconds: 600}
```

On the `tool_result` that you send immediately for a slow call, set `status: "running"`. The client above retries up to 10 times, and the hash caps a single wait at 600 seconds, which your application enforces. Don't put `is_error` on a block that has `status`.